Invezgo's connector for Claude covers flows and market movers on the Indonesia Stock Exchange (IDX). Foreign flow is included, described in the listing as net buy/sell asing. The same group of data contains top gainers and losers, top accumulation, momentum and sector rotation. A sample request from the Claude marketplace listing that concerns foreign flow is "Show foreign net buy for BBCA this week".